`page` and `pageSize` are the two pagination parameters in TRES Finance ledger URLs, and both take integers. The tres-ledger-link skill, part of the TRES Finance plugin for Claude Code, tells Claude to omit `page` when its value would be `1` and to omit `pageSize` when its value would be `20`, which is the default. Either parameter therefore appears in a generated link only when it differs from those values.